**The `http://localhost:` redirect URL in an `mcp-remote` sign-in**

The `http://localhost:` URL that your browser redirects to after approval completes an `mcp-remote` sign-in for a Claude Desktop SSH session. This applies to a Linux remote machine and a `claude_desktop_config.json` entry without an `env` block. Copy the whole URL, disregarding any page load error. With `mcp-remote` still running in the first remote terminal, open a second one and run:

```bash
read -r url && printf 'url = "%s"\n' "$url" | curl --noproxy localhost -K -
```

No prompt appears. Paste the URL and press **Enter**, and the output includes `Authorization successful!`. Press `Ctrl+C` in the first terminal, enter `/mcp` in Desktop's prompt box, and select **Reconnect** in the server's row.